Seeing a Claude API request within your own OpenTelemetry trace is a matter of where the call is made. Start a span for your operation, such as `summarize_issues`, and invoke the Anthropic SDK from within it. Your span becomes the outermost layer. Directly under it sits the SDK span, and nested inside that one is the API span.